**Q: We're on Bedrock, which I thought was supported. Why does the Claude Office add-in say it can't use our inference provider?**

Two Bedrock setups aren't supported when Claude for Microsoft 365 takes its connection from the Enterprise Admin Console, and each has its own message:

| Message in the add-in | Cause |
| - | - |
| "This add-in can't use your organization's inference provider" | The connection uses Bedrock Mantle. |
| "This add-in can't use your organization's Bedrock base URL" | The connection has a custom Bedrock base URL. |

Your wording matches the first row, so your connection uses Bedrock Mantle. An admin can either change the connection on the Connection page, which changes it for Claude Desktop too, or turn off add-in sign-in and deploy the add-in with its own connection.